**Q: `cmek_key_revoked` in a Compliance API local session transcript. Meaning?**

It is one of the `reason` values on a message whose `provenance.type` is `content_unavailable`, returned by GET `/v1/compliance/apps/sessions/local/{local_session_id}/messages`. It means the turn's content is encrypted under your organization's customer-managed key and that key is unavailable. The endpoint therefore cannot return the content, and the message's `content` array is empty. The relevant fields look like this:

```json
"content": [],
"provenance": {"type": "content_unavailable", "reason": "cmek_key_revoked"}
```

Keep it separate from the other reasons in your handling: `retention_elapsed` concerns the retention boundary and `oversize` concerns message size, while `cmek_key_revoked` points to the state of the key.